**`BetaManagedAgentsBedrockDeltaType`**

`BetaManagedAgentsBedrockDeltaType` is a type in the beta Claude Managed Agents API for Amazon Bedrock, listed with the Sessions resource. It is a string with exactly two allowed values. The first is `"agent.message"` and the second is `"agent.thinking"`. No other value is part of its definition.

```
BetaManagedAgentsBedrockDeltaType = "agent.message" or "agent.thinking"
```